Diego's startup does not run its own monitoring servers and uses Grafana Cloud instead. Browsing the Claude marketplace, he finds a listing whose title suggests that it is meant for teams with their own installation, and he wonders whether it excludes him.

It does not. The Grafana (self-hosted) plugin for Claude Code works with both self-hosted Grafana and Grafana Cloud instances. Its listing describes it as being for self-hosted Grafana "or any Grafana with a service-account token". Diego needs Docker, since the Grafana MCP server runs locally in a Docker container, and a Grafana service account token. After installing the plugin, he configures the Grafana URL and the token for his Grafana Cloud instance and begins writing prompts.